**`CreateCustomizedUIMgr` and the Custom UI creation order**

`CreateCustomizedUIMgr(&pMgr)` is the global call that creates the manager in Custom UI mode of the Zoom Meeting SDK for Windows, the mode in which an app supplies its own meeting window. The partner-built Zoom plugin in the anthropics/knowledge-work-plugins repository lists it first among six steps taken during meeting connect. The manager gets its listener next, then the container is built and configured, and video elements come last.

```cpp
CreateCustomizedUIMgr(&pMgr);                             // 1. manager
pMgr->SetEvent(&listener);                                // 2. destroy notifications
pMgr->CreateVideoContainer(&pContainer, hParentWnd, rc);  // 3. rendering surface
pContainer->SetEvent(&containerListener);                 // 4. layout/render events
pContainer->Show();                                       // 5. appearance, with SetBkColor()
pContainer->CreateVideoElement(&pElement, type);          // 6. render slots
```